Each evening Priya, an operations planner, closes her laptop expecting a 6 a.m. inventory summary from Claude to be waiting. Instead, the job only starts once she opens the lid at nine.

Her company uses Claude Desktop on third-party (3P), the deployment mode that routes inference through a provider the organization configures, and this is how it behaves. Sessions on 3P are local, with Code sessions over SSH as the exception. The device has to be awake for long processes and scheduled tasks to run. A scheduled task that is missed because the machine was asleep is not lost, since it runs when the device wakes up.

To have the summary produced at 6 a.m., Priya needs her laptop awake at that time. The same applies to any long process she starts before leaving.